**My Claude Code mod's `turn.start` hook is firing far more often than it used to. I thought it only heard the main conversation?**

It did until Claude Code 2.1.299 (October 14, 2026), which changed the `turn.start` mod hook to also hear subagents' and teammates' turns. Tell them apart with `e.agentId`, which is absent on the main loop. To keep the old behavior, act only when `e.agentId` is absent.

Two other mod hooks gained abilities in that release. The `skill.prompt` hook began receiving the skill's frontmatter, source, plugin name and file path. The `session.append` hook got a `queue` door, which lets a mod make the transcript's queue records differ from the prompt as sent.